**openshell-policy: one host, one account**

The openshell-policy reference in anthropics/claude-quickstarts is built for a single sandbox host. Its ledger, stops, evidence and starting grants are all files on that machine, and a second host keeps its own set. A stop issued on one host therefore never reaches the other, and shrink, the step that removes unused access, would drop a rule that only the other host's sessions use. A fleet would need those four things in a shared store, which the reference does not build. On the host, the dispatcher, reviewer, audit collector, `stop` and `resume` run as the same account because each writes `state/`.